Getting a survivor of sexual violence to a trained human sooner, without substituting AI for that human, is the purpose Claude serves at RAINN, the Rape, Abuse & Incest National Network. William Bondurant, RAINN's CTO, told Anthropic that the organization is not putting up a bot to triage people. He described everything Claude does there as "on the way to that connection, not in place of it," which matches the principle guiding RAINN's adoption of Claude across its operations.